The `claude-code/claude-md/` directory of the GitHub repository anthropics/claude-code-playground is a collection of real `CLAUDE.md` files that people on the team use. Its layout is one folder per file, so every `CLAUDE.md` file has a folder of its own. The directory belongs to the repository's `claude-code/` area, which shows how team members actually configure Claude Code. The repository describes the entries in that area as personal setups shared as-is, not recommendations.